# The harness and the tool call in Claude API agents

An agent built on the Claude API has two parties. Claude emits tool calls, and the *harness*, the developer's surrounding program, handles them. Claude has no knowledge of where the application's security boundary lies, what its approval policy requires, or what interface its users see. The harness can act on those matters only through what a tool call exposes, so the call's shape sets the limit on what the harness can do.

## Two shapes

A call to a **bash tool** carries a command string. That is powerful for Claude, since almost any action can be expressed as a shell command. For the harness it is opaque: all actions arrive looking alike.

A call to a **dedicated tool** is specific to one action and carries typed arguments. Moving an action out of bash and into such a tool is called *promoting* it. The harness gains a hook for that action, where it can intercept the call, gate it, render it, or audit it.

## An illustration from Claude Code

Asking the user a question is an action that benefits from custom UI, and Claude Code promotes it to a tool. Because the question arrives as its own tool call, the application can do three things with it:

- display it as a modal;
- present options for the user to pick from;
- block the agent loop until an answer comes back.

Each behavior belongs to the application's interface, which Claude does not know about. The dedicated tool gives the harness a recognizable event to attach that interface to.